The settings saved without an error, and the engineer behind a contract-furniture quoting bot wants evidence that data now lands in the company's bucket before he switches customers over.

Enterprise Frontier Safeguards (EFS), in beta on Claude Platform, has a defined check:

1. Send test requests to the workspace, with no sensitive data in them.
2. Watch the bucket selected under **Sealed Safety Data storage**. Once the bucket selection takes effect, new objects appear under `slab/` or `safeguards-data/slab/`.
3. Wait 10 minutes after the first new object, then send real traffic.

Sealed Safety Data is prompts, responses, and model reasoning encrypted in Anthropic's format, so his team can't read it even in its own bucket. If another workspace already sends data to that bucket, new objects prove nothing, and he should ask the Anthropic account team first.